**Getting an answer from Claude that fits your situation**

Suppose you need an email for an enterprise client whose software integration is slipping by two weeks. The client has been patient, but this is the second delay, and the message should be professional but apologetic. If you put all of those details in the prompt, Claude can write for that reader. If you type only "Write an email about the project delay," those specifics are absent from the request. This missing context is what lies behind the common problem of a too-generic response, which is fixed by adding audience, role or constraint details.